**Q: I've maintained a few projects, and I assume the claude-for-legal Code of Conduct follows me outside GitHub threads if I'm speaking for the project somewhere public. True?**

Yes, that's correct. The Code of Conduct of Anthropic's anthropics/claude-for-legal repository states that it also applies when an individual is representing the project in public spaces. The condition there is representing the project. Separately, the code covers all project spaces: issues, pull requests, discussions, and any other communication channels associated with the project. A comment on a pull request is therefore in scope, and so is a message in another channel tied to claude-for-legal.